# Reference: files that skill scanning can't open in Claude Desktop on 3P

When skill scanning is on in Claude Desktop on third-party (3P), a model checks user-saved skills for signs of malicious content. Some files are closed to it: compiled programs, Word, Excel, and PowerPoint files, databases, and archives such as `.tar.gz`. The model sees their names at most.

## Whether the app saves the item

| Claude Desktop version | Behavior |
| - | - |
| Before 20.3155.0 | A skill with any of these files isn't saved |
| 20.3155.0 or later | The skill is saved |
| 20.10192.0 or later | An uploaded plugin with these files is saved too |

Saving doesn't mean inspection. Nobody has checked what these files hold, and Claude can run a program among them during a session.

## Which result the item gets

The table assumes that everything else in the skill or plugin passes.

| Kind of file | Result |
| - | - |
| Programs, compiled libraries, archives, and Office files that can hold macros, such as `.docm` | **Caution** |
| Other Office files such as `.docx`, databases, and media files such as `.webp`, in 20.10192.0 or later | **Pass**, unless the file doesn't begin as a file of its type does |
| The same Office, database, and media files in a skill, before 20.10192.0 | **Caution** |

For the first row, the scan record, which is the log record that the app sends about each scan, carries a summary that begins with "The scan couldn’t open every file."